An IT administrator at a library network hosts a question-answering page for staff. One step asks Claude to sort search hits by relevance, and whenever that request fails, staff see an error page even though the search itself found usable documents.

The Claude Cookbook guide "Retrieval augmented generation" (July 2, 2024) builds two fallbacks into `rerank_results`, its Python reranking function that calls `claude-haiku-5-5`. The first applies when no valid indices can be parsed from the reply. It uses the top `k` documents in their original order:

```python
if len(relevant_indices) == 0:
    relevant_indices = list(range(min(k, len(results))))
```

The second is the handler on the `try` block that surrounds the API call and the parsing. Any exception is printed, and the top `k` results come back without reranking:

```python
except Exception as e:
    print(f"An error occurred during reranking: {str(e)}")
    return results[:k]
```

On either path, the administrator's page still receives the leading vector search results to answer from.